**Thirty seconds of silence from a site**

Thirty seconds is how long Claude Code's WebFetch tolerates a site that sends no data before it gives up. That figure replaced a wait of a minute or more when Claude Code 2.1.336 was released. Anyone who needs a different threshold can set one, and setting 0 disables the limit altogether. The control for both is the environment variable `CLAUDE_CODE_WEBFETCH_SILENCE_MS`.